For Claude to hold its replies whenever a Slack channel has a guest in it, a workspace update like this Python one does the job in every channel that inherits from the workspace:

```python
client = anthropic.Anthropic()

workspace = client.beta.organization.claude_tag.slack_workspaces.update(
    "slws_011CZkZnWa7xPc3uJfZe5LgT",
    settings={"guest_policy": {"type": "restrict"}},
)
```

Be aware that sessions Claude is running in those channels can end. The setting is the Claude Tag guest policy, sent as `{"type": "restrict"}` and read back from `workspace.settings.guest_policy`. The Claude Tag API is in beta and open to Claude Enterprise organizations only.